The `otlpContentCapture` device key and the organization's **Content capture** checkboxes, which choose content for Cowork's OpenTelemetry events on Team and Enterprise plans, each need a minimum Claude Desktop version. The key needs 1.15962.0 for a session on the user's computer and 1.22209.3 for a session in the cloud. The checkboxes need 1.26832.0 for a session on the user's computer. An earlier version ignores the setting.